Suppose a professor chooses "formal review queue" as the supervision style but later describes review as "lighter-touch, through case rounds." Claude is instructed to show both answers and ask which one governs. It should likewise confirm names, dates and court references that shifted during the interview, and offer to fill gaps on the spot, for example a missing handbook upload, empty flag triggers or a practice area lacking templates, rather than deferring them to a `--redo` run. These three catches make up the in-order re-read that the legal-clinic `cold-start-interview` skill in anthropics/claude-for-legal requires before saving the practice profile.